GitHub hosts a much larger collection of MCP servers than the remote MCP server examples in Anthropic's Claude Platform documentation. Hundreds more can be found at https://github.com/modelcontextprotocol/servers. A remote MCP server provides remote access to services and tools through the MCP protocol, and Claude API developers connect to one with the Anthropic MCP connector API. Wherever a server was found, users should connect only to remote MCP servers they trust and should review each one's security practices and terms first.